**Claude Enterprise and restricted agency data**

Claude Enterprise is not authorized under FedRAMP, the certification for cloud services. Anthropic says that, as a result, agencies holding criminal justice information (CJIS), federal tax information (IRS Publication 1075), or similarly restricted data typically choose another deployment. The usual choices are Claude for Government, Claude through Amazon Bedrock in AWS GovCloud, or Claude through Google Cloud Vertex AI with Assured Workloads. These are used inside an environment that the agency's security team has approved.